Ruth produces a panel podcast with four guests. For the show notes she needs to know who said what, and for the video version she needs a separate caption file to upload.

The /transcript command in the VideoDB plugin, listed in the Claude marketplace, gets the transcript of a video or audio file:

```
/videodb:transcript <YouTube link, URL or m- id> [timestamps | speakers | srt | vtt | "translate to Spanish"]
```

She identifies the episode by YouTube link, URL or m- id (an identifier beginning with m-), then chooses an option. The speakers option suits her show notes, and srt or vtt, two subtitle file formats, suit the caption file. The timestamps option is also offered, as is "translate to Spanish". Translations come from VideoDB's hosted AI models.